**Restricting the login method and choosing a gateway URL in Claude Code**

Pointing Claude Code's login screen at a particular gateway URL can be done only from user settings or managed settings, with the key `forceLoginGatewayUrl`. Limiting login to claude.ai, Claude Console, or a cloud gateway is allowed more widely, including in `.claude/settings.json` and `.claude/settings.local.json` as well as the user and managed locations. That restriction is set with `forceLoginMethod`.